**`Could not locate the Claude CLI on PATH`**

The Claude Code VS Code extension shows this error on Windows when three conditions hold together: Claude Code is opened in the integrated terminal, that terminal's shell is PowerShell, and the extension can't find the installed `claude` executable on PATH. The extension won't launch Claude Code until it finds the installed `claude` there. The full message reads:

```text
Could not locate the Claude CLI on PATH. You can install it or add it to your system PATH (not only your PowerShell profile), then restart your editor.
```